For pulling items out of the Things task manager during a Claude conversation, a Claude marketplace extension supplies `get_areas`, `get_todos` and `get_projects`, along with `get_tags`, `get_tagged_items` and `get_recent`. Tags appear in two separate tool names in that group, `get_tags` and `get_tagged_items`. The extension that includes all six is Things (AppleScript), made for Claude Desktop.